**Sharing a customized /performance-report skill**

Once customized, the `/performance-report` skill from the Marketing plugin for Claude Cowork carries the team's KPI definitions, its deck template, and its artifact layout. Sharing that version with teammates means every campaign owner reports the same way. Leadership then reads one consistent recap, no matter which program it came from.